**Q: A coworker may have added Anthropic's service principal months ago. What happens if I create it again, and how do I check?**

During Azure Key Vault setup for Claude's customer-managed encryption keys (CMEK), `az ad sp create --id 8635ae1a-3e5d-44e8-a4ed-e0f614466f87` exits with an "already exists" error if the principal is there. That doesn't block you.

With the Azure CLI, fetch the `id` that you would have copied from the create output:

```bash
az ad sp show --id 8635ae1a-3e5d-44e8-a4ed-e0f614466f87 --query id -o tsv
```

In the Azure portal, just move on to the next step. To confirm the principal there, open **Microsoft Entra ID > Enterprise applications**, clear the default application-type filter, and search for `anthropic-cmek-client-us`.